# Runbook: cleaning up old Skills and files after the August 27, 2026 SDK releases

Use this procedure when a maintenance script that calls `client.beta.skills` or `client.beta.files` moves to a newer Claude SDK.

**1. Check the SDK version.** The behavior described here began in Python SDK 1.2.0, TypeScript SDK 0.122.0, Go SDK 1.68.0, Java SDK 2.59.0, Ruby SDK 1.67.0, and C# SDK 12.44.0, all covered by the August 27, 2026 release.

**2. Review how the script parses responses.** In those versions, the two beta namespaces stopped sending the `files-api-2025-04-14` and `skills-2025-10-02` beta headers. They began returning the shapes that `client.files` and `client.skills` return. Code written for the beta shapes needs updating.

**3. Search for headers set by hand.** A request that still sends one of those beta headers keeps receiving the beta shape. Decide which shape the script expects, then keep or remove the header to match.

**4. Inspect every delete call before running it.** From these versions on, `client.beta.skills.delete()` removed a Skill together with all of its versions. Confirm that no version of a listed Skill is still needed.

**5. Rename the type.** The beta Messages type for a container Skill reference changed from `BetaSkill` to `BetaContainerSkill`. Update imports and annotations.

**6. Pick the scope of the key.** The Claude Console gained two key types on the same date: personal keys, which act as you, and service account keys, which act as a service account. Either type can be scoped to one workspace or to the organization. A cleanup limited to one workspace needs only the workspace scope. A key scoped to the organization works in any workspace where its account is a member and can use the API. It also works on admin endpoints, so choose that scope only when the script needs the wider reach.